# Code Review: A Chain-of-Thought Classifier Call on Claude Haiku 5.5

**Change under review.** A Python function using the `anthropic` SDK sends an insurance support ticket to `claude-haiku-5-5`. It follows the Claude Cookbook guide "Classification with Claude" (May 19, 2024), and its prompt requests the format `<response><scratchpad>...</scratchpad><category>Label</category>`, where the scratchpad holds Claude's reasoning. The submitted version sets a temperature of 0.0 and returns the entire reply.

**Comment 1: remove the temperature setting.** The author cited the guide's Promptfoo results, which list five temperatures (0.0, 0.2, 0.4, 0.6 and 0.8). Promptfoo is an evaluation toolkit, and that run was recorded with `claude-haiku-4-5`. Current Claude models no longer accept `temperature`, so sampling should stay at its defaults here.

**Comment 2: return only the label.** The reply contains the scratchpad as well as the category. Stop generation at the closing tag with `stop_sequences`, join the text blocks, and keep whatever follows the last opening tag:

```python
response = client.messages.create(
    messages=[{"role": "user", "content": prompt}],
    stop_sequences=["</category>"],
    max_tokens=4096,
    model="claude-haiku-5-5",
)
text = "".join(b.text for b in response.content if b.type == "text")
return text.split("<category>")[-1].strip()
```

The filter `b.type == "text"` limits the join to text blocks, and `.strip()` trims whitespace around the label.

**Comment 3: the prompt design is approved.** Combining retrieved examples (RAG, retrieval-augmented generation) with chain-of-thought reasoning matches the guide's production recommendation for best accuracy. That combination scored 95.59% in the recorded Promptfoo run. The pull request description should attribute the figure to `claude-haiku-4-5`, since this function calls a different model. To get a number for Claude Haiku 5.5, re-run the Promptfoo evaluation with the temperature lines dropped and compare models instead.